Handing a legacy modernization job to a colleague, or picking it up in a new Claude Code session, works when progress does not live in a chat transcript. Anthropic's Code Modernization plugin (`code-modernization` in the `claude-plugins-official` marketplace) is built that way. What its later commands consult is on disk: the brief, the intent and `PREFLIGHT.md`. Whoever takes over runs the `status` command, `/code-modernization:modernize-status <name>`, to see where the work stands and what is next, and then carries on.